**Does it matter whether I start with a directory or a bucket if I might change later?**

*We're piloting the Files API (preview) on one host with self-hosted Claude Managed Agents. A directory looks quickest, and I expect we'll pick something else eventually.*

It matters for the files that you store before the change, because files stay in their first store.

- **Earlier store is a bucket:** after you switch, the server can still read its files, provided that the server keeps access to that bucket.
- **Earlier store is a directory:** after you switch, its files return a `500` error until you change the server back to that directory.

Files from a directory-based pilot would therefore be unreachable while the server uses the new store. Keep the earlier store in both cases.